**Q: Managed Agents stream, TypeScript SDK: some events have no `id`. Bug?**

That's expected. Live preview events on a Claude Managed Agents session stream carry no `id`. A loop that deduplicates on event ID has nothing to key them by, so it should skip them at the top, before the lookup:

```ts
const seenEventIds = new Set<string>()
const stream = await client.beta.sessions.events.stream(session.id)

for await (const event of stream) {
  if (!('id' in event)) continue // live previews have no id
  if (!seenEventIds.has(event.id)) {
    seenEventIds.add(event.id)
    handle(event) // your handler
  }
}
```

Only events that have an ID reach the dedupe set and the handler. The snippet leaves out the exit conditions, which a full loop also needs.